If a retried turn proceeds without the reasoning that Claude Fable 5.2 built up earlier, check which model handled the retry. On the Claude API, thinking blocks from Claude Fable 5.2 survive only on Claude Fable 5.2, Claude Mythos 5.2, and Claude Opus 5.6, and the API removes them for turns on any other model without raising an error. Retries get no exemption from this. A retry on one of Claude Fable 5.2's permitted fallback targets is a turn on another model and follows that same rule.